**Zoom Video Management: Permissions scopes**

The Permissions group of Zoom Video Management holds four endpoints that work on channel permissions. In the granular OAuth scopes reference of the partner-built Zoom plugin's oauth skill (anthropics/knowledge-work-plugins), each has its own scope, shown below, and each scope is also listed with `:admin` appended, as in `video_mgmt:update:permissions:admin`.

```
List channel permissions     video_mgmt:read:list_permissions
Create channel permissions   video_mgmt:write:permissions
Update channel permissions   video_mgmt:update:permissions
Delete channel permissions   video_mgmt:delete:permissions
```